**Q: I built a Slack workflow that posts each new ticket into a channel we share with a customer and tags `@Claude` for a summary. Claude never responds to it. How do I get an answer?**

Have a person ask. In a Slack Connect channel (one shared with another company), Claude Tag doesn't reply to messages posted by another app, a bot, or a Slack workflow, and including `@Claude` in the automated message doesn't change that.

Claude does still read the workflow's message as context. So once the ticket is posted, someone can reply to it with something like "`@Claude` summarize this ticket," and Claude answers that person. This assumes Claude is turned on in the channel, with **How should Claude work in channels with guests** set to **Channel only** or **Full access**.